After a holiday rush, a toy retailer's support engineer has to retire temporary call lines, adjust the ones that remain, and drop a colleague from a booked return call. She wonders how many permissions that takes.

Two are enough. In the Zoom plugin for Claude, hosted in `anthropics/knowledge-work-plugins`, the granular scopes reference groups these Zoom Contact Center endpoints under two OAuth scopes, the permission strings an app requests.

`contact_center:update:queue:admin` covers updating a queue, updating a queue's interrupt settings and assigning a queue menu based interrupt.

`contact_center:delete:queue:admin` covers deleting a queue, batch deleting queues, deleting a queue's interrupt menu configuration and deleting an attendee from a scheduled callback event.

Removing the callback attendee therefore shares its scope with deleting whole queues. Interrupt work is split between the two: assigning the menu is an update, and deleting its configuration is a delete.